Two Claude Platform offerings, Enterprise Data Controls (beta) and Enterprise Frontier Safeguards (EFS), serve different needs. Enterprise Data Controls turns off Anthropic Human Review, Anthropic's own review of automated safety findings, on Anthropic-managed storage. EFS lets an organization bring its own storage and do its own review. Eligible enterprise organizations receive both when they accept the terms on the Programs page of the Claude Console.